**Q: Admin API key plus `workspace_id` in the same Anthropic Terraform provider block. Allowed?**

No. An Admin API key is an organization-level credential, and a provider block that uses one can't set `workspace_id`. The same restriction covers a federation token or a login token whose only OAuth scope is `org:admin`.

On the Claude API, such a block still needs its organization pin, so write it with `organization_id` and leave the workspace argument out:

```hcl
provider "anthropic" {
  organization_id = "00000000-0000-0000-0000-000000000000"
}
```

The word "only" matters for tokens. Logins and federation profiles that aren't limited to `org:admin` do act in a workspace, and `workspace_id` can check it.